Effort, the Claude API parameter that controls how much a model thinks, is the preferred lever for reducing token cost on Claude Opus 5. For most tasks, keeping thinking enabled at `low` effort gives better performance than disabling thinking, and the cost is similar. Leaving thinking on has a second benefit. It is the primary mitigation for two artifacts that Claude Opus 5 occasionally shows when thinking is disabled: tool calls written into the visible text, and internal XML tags leaking into the response.